**Which tool output counts as untrusted, and where do I put it?**

*When a slow job finishes in my Claude async tools app on the Messages API, I was going to paste the output into the system prompt so Claude notices it. It's only the late stuff I need to be careful with, right?*

Treat all of it as untrusted. Async tools produce a first result, the `tool_result` with `status: "running"`, and a late result sent for the same call afterward. The caution covers first results, late results and the output of every other tool while a call is running. As for placement, keep tool output inside `tool_result` blocks. Don't move it into `system` prompts or plain user `text` blocks, so send your finished job's output as that second `tool_result`.